For a whole team to get the same MCP (Model Context Protocol) server in Claude Code, the server's definition has to travel with the repository. The file that carries it is `.mcp.json` in the project root, and it must be committed to version control. The connection isn't silent for teammates: after cloning and starting Claude Code, each one sees a prompt to approve the server before it connects. To write the entry into that file, add the server at project scope:

```bash
claude mcp add --scope project --transport http claude-code-docs https://code.claude.com/docs/mcp
```